**We route across several Claude model families. Is Linked billing limited to Opus and Sonnet?**

**Answer:** No. Linked billing, the Claude API beta that bills requests to a customer's Claude organization, supports models from five families:

- **Fable:** `claude-fable-5-2`, `claude-fable-5-1`, `claude-fable-5`
- **Mythos:** `claude-mythos-5-2`, `claude-mythos-5-1`, `claude-mythos-5`, `claude-mythos-preview`
- **Haiku:** `claude-haiku-5-5`, `claude-haiku-4-5-20251001`
- **Sonnet:** `claude-sonnet-5-6`, `claude-sonnet-5-5`, `claude-sonnet-5`, `claude-sonnet-4-6`
- **Opus:** `claude-opus-5-6`, `claude-opus-5-5`, `claude-opus-5`, `claude-opus-4-8`, `claude-opus-4-7`, `claude-opus-4-6`, `claude-opus-4-5-20251101`

Compare your router's model IDs against these exact strings, since support is listed per model version rather than per family. Requests that send `billing_policy` need the beta header `user-profiles-billing-2026-10-01`, whichever of these models they use.